**We're about to turn off operator-only authentication so only customers' own access tokens can bill. Does anyone get left behind?**

Yes: every customer who approved only `org:billing_attribution`, the deprecated scope in Claude Platform's Linked billing (beta). They have no token of their own and are billed solely as your app's operator service account, so billing them stops when you turn off operator-only authentication. The other event that stops billing for such a customer is the end of their connection, the link between their Claude organization and your app.

Give these customers their own tokens before you change the setting. Turn on `billing:attribution` and **Offline access** on the **Permissions** tab, confirm the app has a default workspace, and have each one approve again with `billing:attribution offline_access`.